**Section 4.1, Overall Design: consistency requirement**

Section 4.1, Overall Design, of the NIH/FDA clinical protocol template in Anthropic's anthropics/healthcare clinical-trial-protocol skill opens by saying that the scientific integrity of a trial and the credibility of its data depend substantially on the trial design. It then directs that the description of the design should be consistent with two earlier parts of the protocol, the Protocol Synopsis (section 1.1) and the Protocol Schema (section 1.2).